**Q: I'm curious what a real evaluation looked like at Presien. What kind of task did they hand Claude?**

A: Presien, which builds safety computer vision for construction and mining machinery, tested with real worksite data and a multi-step prompt: "Identify recent high-risk trenching detection events, then create a toolbox talk for site crews, save a draft email to site leads, and block tomorrow morning in my calendar to review before sending." Detection events are the hazards flagged by Presien's on-machine vision models. According to Anthropic's case study on Presien, Claude executed the full sequence, reasoning across video, events, telemetry and policy documents. The case study doesn't name the Claude model version tested.